**`disableDeploymentModeChooser` before updating Claude Desktop**

`disableDeploymentModeChooser` should be added to the profile before devices update, if those devices left the Enterprise Admin Console's configuration on a Claude Desktop release earlier than 2.37337.0. Having left on an older release doesn't exempt a device: if its profile has no key that restricts the deployment mode, it goes back to the console's configuration too. If you add the key later, it takes effect at the device's next launch.